A consultancy maintains library-catalog software for clients on different stacks. One engineer wants a search-and-replace sheet so that each repository can move from Claude Models on Google Cloud (Google managed) to Claude Models on Google Cloud (Anthropic managed) without guessing at names.

Each SDK has its own replacement for the code that creates the client:

| Language | Google managed | Anthropic managed |
|---|---|---|
| C# | `AnthropicVertexClient` | `AnthropicGoogleCloudClient` |
| Go | `vertex.WithGoogleAuth()` | `googlecloud.NewClient()` |
| Java | `VertexBackend` | `GoogleCloudBackend` |
| PHP | `Anthropic\Vertex\Client` | `Anthropic\GoogleCloud\Client` |
| Ruby | `Anthropic::VertexClient` | `Anthropic::GoogleCloudClient` |
| Rust | `vertex::ClientBuilder` | `google_cloud::Client` |

The import changes along with the client, and the package that provides the new client has to be installed first. One repository uses shell scripts with cURL, and renaming won't help there: a cURL request needs a different URL, different headers, and a different body.